**Q: Which feature helpers does the Zoom Video SDK for Linux have, and how do I get hold of one?**

Feature helpers are per-feature objects that control your own streams and actions, and each comes from a getter on the `IZoomVideoSDK` singleton, the SDK's root object. The Zoom plugin's video-sdk skill in Anthropic's knowledge-work-plugins repository lists these getters: `getAudioHelper`, `getVideoHelper`, `getShareHelper`, `getChatHelper`, `getRecordingHelper`, `getLiveStreamHelper`, `getLiveTranscriptionHelper`, `getCmdChannel`, `getPhoneHelper`, `getCRCHelper`, `getWhiteboardHelper` and `getSubSessionHelper`. One name breaks the pattern: `getCmdChannel` has no "Helper" suffix and returns an `IZoomVideoSDKCmdChannel`. The others return types named after the getter, as in this call:

```cpp
IZoomVideoSDKVideoHelper* video = video_sdk_obj->getVideoHelper();
```